# Prompt review: a draft inbox cleanup request for Claude in Chrome

A colleague drafted this prompt for Claude in Chrome, the extension that can work through a Gmail inbox in the browser:

```
Get rid of the junk in my inbox.
```

**Comment 1: define what to flag.** "Junk" names no criteria. List categories: retailer and brand promotions, newsletters unopened for 3+ months, automated notifications such as delivered shipping updates and expired calendar reminders, and marketing from SaaS products.

**Comment 2: define what to leave alone.** The draft protects nothing. Exclude emails from actual people, anything with attachments, and anything from your company domain.

**Comment 3: ask to review first.** Add this line:

```
Output: Show me the list organized by sender so I can review before deleting.
```

With that instruction, Claude reports the flagged emails with counts per category and sender, notes what it did not touch, and asks whether to delete everything or keep certain senders. A short reply completes the job: "Keep Morning Brew and the Figma updates. Delete everything else."

**Comment 4: check the permission mode.** Two things determine whether Claude asks before it clicks action buttons like "send," "publish," "post" or "submit": the wording of the request and the permission mode. Those buttons cover sending emails, posting to social media, submitting forms and messaging others for you. To see such actions beforehand, state that in the prompt and consider Manually approve (Ask before acting in the classic side panel).

**Comment 5: save the revised version.** Once it works well, ask Claude to save it as a skill. Typing "/" then lets you select it without rewriting the prompt. In the classic side panel, the shortcut icon below the prompt saves it as a shortcut.